Signing up ahead of time was required for office hours, whereas a demo could be visited on a drop-in basis in the gaps between sessions. Both were available all day at Code w/ Claude 2026 Tokyo. The timed sessions themselves were each labeled on the agenda as Founder stage, Builder stage or workshop. At 10:00 Japan Standard Time, for instance, one of each was scheduled to begin.